Time granularity on `/v1/organizations/usage_report/messages` has three settings, and each matches a kind of report. Pick `1m` for minute-level analysis, `1h` for daily patterns, and `1d` for weekly or monthly reports. The setting is passed as the `bucket_width` query parameter, for example `bucket_width=1d`, and it fixes the interval over which usage is aggregated. This endpoint is part of the Usage and Cost API, a legacy API on Claude Platform that is supported for Claude Console organizations.